Amendment A2 of the run1-toml Translation Rulebook in anthropics/code-migration-kit-with-claude-code settled encoder errors and null output for the TypeScript port of toml 0.10.2. Encoder-side `ValueError` and `TypeError` map to `Error` and `TypeError` with byte-identical messages, because messages are part of the parity surface, the behavior on which both versions must match. A `null` reaching `dump_value` renders as "null" where Python prints "None", which is accepted and parity-normalized. Inside inline tables, `null` is emitted and never skipped.